# Test plan: Python checks for a tool search integration

These checks guard an application that uses the Claude API's tool search tool (Claude 4.5 and later models). They run against request bodies held as Python dictionaries. `followup` is the request sent after Claude has searched and called a discovered tool, and `assistant_content` is the content list that the API returned.

```python
SEARCH_TYPES = {"tool_search_tool_regex_20251119", "tool_search_tool_bm25_20251119"}

def check(first, followup, assistant_content):
    for tool in followup["tools"]:
        if tool.get("type") in SEARCH_TYPES:
            assert not tool.get("defer_loading")          # 1

    assert followup["tools"] == first["tools"]            # 2
    assert followup["messages"][-2]["content"] == assistant_content  # 3

    answered = {b["tool_use_id"] for b in followup["messages"][-1]["content"]
                if b["type"] == "tool_result"}
    assert not any(i.startswith("srvtoolu_") for i in answered)      # 4
    called = {b["id"] for b in assistant_content if b["type"] == "tool_use"}
    assert called <= answered                             # 5
```

1. **The search tool stays loaded.** Neither variant's own entry may have `defer_loading: true`.
2. **Deferred definitions are still sent.** The flag governs the context window, not the request. Each request needs every full definition, because the API searches them and uses them to expand `tool_reference` blocks.
3. **Search results are preserved.** The `tool_search_tool_result` block, with its nested `tool_search_tool_search_result` and `tool_references` array, remains in the history without edits.
4. **The search call gets no reply.** The `server_tool_use` block describes work already done on Anthropic's servers, so a `tool_result` must never target an ID like `srvtoolu_01ABC123`.
5. **The discovered tool gets one.** One response can contain text, the search call, its results and a `tool_use` block such as `toolu_01XYZ789`, finishing with `stop_reason: "tool_use"`. The application executes that tool and returns its `tool_result` as in standard tool use.